A shipyard's engineer has split the rollout of an internal maintenance-manual assistant into two weeks: configure the workspace now, and look at the organization's activity recording afterward.

For Enterprise Frontier Safeguards (EFS, in beta) on Claude Platform on AWS, the second item comes first. Enabling EFS for a workspace also enables Access Transparency there, unless the workspace already has it. Access Transparency records Anthropic personnel access to the data it covers, and it depends on the Compliance API. While the Compliance API is off, Access Transparency can't turn on, so Anthropic refuses the save.

Confirm that the **Compliance API** toggle on the Claude Console's Compliance page is on, then save the workspace's EFS settings on the Data retention page. This step is one-way: after Access Transparency is on, you can't turn it off.